**Giving an agent your organization's own expertise**

Workflows specific to your organization can be defined through the Skills API and then attached to an agent in Claude Managed Agents (beta). The result is a custom skill, identified by the `skill_id` that comes from that API. Specifying `version` is optional, so this Python argument for agent creation leaves it out:

```python
skills=[
    {"type": "custom", "skill_id": "skill_abc123"},
]
```